An IT technician at a small architecture firm supports designers on Macs, office staff on Windows and one engineer on Linux. All of them want Claude to work with files on their machines, and a few installed the app some time ago.

Claude Desktop is available for all three systems: macOS, Windows and Linux. It is the first prerequisite for connecting local Model Context Protocol (MCP) servers to Claude in this setup, such as the Filesystem Server, which runs on the computer and gives Claude file tools. New users download the installer for their operating system from claude.ai/download.

Where Claude Desktop is already installed, the technician confirms that it is the latest version by clicking the Claude menu and selecting "Check for Updates...". Each machine also needs Node.js 24 or later for the Filesystem Server.